**Q: Just confirming: in the resume-generator demo's docx skill, you turn the folder of XML back into a Word file once all the edit batches are done?**

Correct. In the tracked changes workflow of the docx skill in the resume-generator demo (anthropics/claude-agent-sdk-demos repository), packing is step five and comes after all batches of changes are complete. Claude converts the unpacked directory back to a .docx file with the pack script:

```bash
python ooxml/scripts/pack.py unpacked reviewed-document.docx
```

Here `unpacked` is the input directory and `reviewed-document.docx` is the Word file produced. Step six, the final verification, then checks that finished document.